**Q: I stream responses on .NET Framework and also monitor beta telemetry destinations. Is there anything in C# SDK 13.20.0 for me?**

Yes, on both counts. The 13.20.0 release of the Anthropic C# SDK, dated 2026-12-10, cut the allocations the client makes while streaming on .NET Framework. It also reduced allocations when deserializing models.

For telemetry, 13.20.0 added `delivery_health.traces` to beta telemetry destinations. That field became more important soon afterward: version 13.22.0 (2026-12-16) removed the deprecated fields from beta telemetry destinations, and from then on `last_error`, `last_error_at` and `last_success_at` had to be read under `delivery_health.traces`, not directly under `delivery_health`.